Nkechi is the one person at a small nonprofit who handles the back-office settings. A volunteer never got their invitation email, an old connection to another service needs removing, and she wants to see which Slack channels are linked. She asks whether Claude can help with that administrative side too.

The Ambiguous plugin in the Claude marketplace lists a group of admin tools, all beginning with `admin_`. For integrations, meaning connections to other services, there are `admin_integrations_list`, `admin_integration_update`, `admin_integration_delete` and `admin_integrations_slack_channels`. For invites the plugin lists `admin_invites_list`, `admin_invite_resend` and `admin_invite_delete`. It also lists `admin_mail_suppression_create` for mail suppression. Judging by name, the volunteer's missing invitation points to `admin_invite_resend`, the old connection to `admin_integration_delete`, and the Slack question to `admin_integrations_slack_channels`. Ambiguous itself is a workspace built for human-AI collaboration.